**Q: Why would a tutorial about Claude begin with a classifier that doesn't call Claude at all and just guesses? Seems like a wasted step.**

It does useful work. The Claude Cookbook guide "Classification with Claude" (May 19, 2024) opens with a random classifier in Python to establish a performance baseline and to verify that the evaluation framework works correctly:

```python
import random

def random_classifier(text):
    return random.choice(labels)

evaluate(X_test, y_test, random_classifier)
```

Here `labels` is the list of insurance ticket categories, `X_test` and `y_test` are the test texts and expected labels, and `evaluate` is the guide's function that scores a classifier. The random score is a lower bound: any real classification approach should significantly outperform it. It also helps quantify how much value the context engineering in the later Claude-based classifiers actually adds.